**Q: Is there anything in my existing Claude API request that could break when I drop to a lower-cost model tier?**

Yes, potentially. Claude models don't all accept the same parameters, so confirm what the target model supports before moving the workload. Check two things in particular:

- **The `thinking` configuration your code sends today.** The target model may reject it.
- **Effort levels.** The supported range and the default vary by model, and a tier may have no `effort` support at all, in which case you evaluate it at its single default only.

After confirming support, reset effort to the target tier's default instead of carrying over the old level, then sweep down from there against your eval. Also review the target model's breaking changes as you would for any model swap.